To show farmers how a planting plan came together, a crop-planning app wants a chat-style view of the exchange between its lead agent and its irrigation helper. The developer currently asks the lead agent to summarize that conversation afterward.

Claude Managed Agents (beta) already puts the exchange on the primary thread, the session-level stream at `/v1/sessions/{session_id}/events/stream`. Two event types carry it, and both include `content`, so each can become a chat bubble.

When the primary thread's agent hands a subagent a task or a follow-up, the stream shows `agent.thread_message_sent`. Its `to_session_thread_id` and `to_agent_name` name the recipient. When a subagent sends back a report or a question, the stream shows `agent.thread_message_received`, with `from_session_thread_id` and `from_agent_name` naming the sender.

Group bubbles by thread ID, because the primary agent can call several copies of one subagent, each in its own thread.